**Choosing how to run a managed agent's tools on your own machine (Python)**

How much of the loop you want to control decides which part of the Anthropic Python SDK to use with a self-hosted environment. For an all-in-one process that polls, sets up sessions and runs tools, pick `client.beta.environments.work.worker(...)`. To execute the calls a session is waiting on while observing each one, pick `client.beta.sessions.events.tool_runner(...)`. When all you need is to claim work items and receive them one by one, pick `client.beta.environments.work.poller(...)`. None of the three has a synchronous version, and all sit in the `beta` namespace.